Before a developer can script a daily Claude Code report for a Claude Console organization on the Claude API, an organization admin has to open the Admin keys page of the Claude Console (https://platform.claude.com/keys/admin-keys) and create a Console Admin API key. The organization must also have access to the Admin API. That key is what calls the Claude Code Analytics API, which such organizations use for free.